**Q: Where should the extra page I'm making for a Claude hillclimb live, and can I save it over `report.html` since mine has more in it?**

Leave `report.html` alone. That name belongs to the report builder's output, and a hand-written eval or hillclimb page always takes a file name of its own, such as `dashboard.html`.

Save it in the flow directory as one static, self-contained `.html` file, and keep the script that builds it right beside it. In the built-in layout that directory is `.claude/hillclimb/<flow>/`. If the inputs review comes first and the directory doesn't exist yet, create it. Build what was asked for, then link to `report.html` for the rest.